**Filling a reasoning panel in an app**

An app that shows the model's thinking beside its answer will have a blank panel if it relies on defaults with Opus 4.7 or later, Sonnet 5 or later, or the 5, 5.1 and 5.2 versions of Fable and Mythos. On those models the Claude API omits thinking text unless the request asks for it. The setting responsible is `display`, and the value to request is `"summarized"`. A TypeScript SDK call to Claude Opus 5.6:

```typescript
const response = await client.messages.create({
  model: "claude-opus-5-6",
  max_tokens: 16000,
  thinking: { type: "adaptive", display: "summarized" },
  messages: [{ role: "user", content: "What is 27 * 453?" }],
});
```